Routing an agent's model calls through your own model gateway means the self-hosted Claude Managed Agents server authenticates with a token that the gateway accepts. Sending them to a cloud provider can mean using that provider's credential, and a Claude API key is another possibility. These are examples of what can occupy one slot among the deployment's three credentials. The slot is held by the server, covers its calls to the inference provider, and is named the inference credential.